An office manager named Beatrix wants Claude to format meeting minutes her way every time, and she fears that packaging those rules will require real programming.

A basic skill for Claude is just a folder with a `SKILL.md` file containing YAML frontmatter and instructions. The frontmatter is the block between the `---` lines, and the markdown below it holds the instructions, examples and guidelines that Claude will follow when the skill is active. The template-skill in the anthropics/skills repository serves as a starting point, and the README shows this layout:

```markdown
---
name: my-skill-name
description: A clear description of what this skill does and when to use it
---

# My Skill Name

[Add your instructions here that Claude will follow when this skill is active]

## Examples
- Example usage 1
- Example usage 2

## Guidelines
- Guideline 1
- Guideline 2
```

Beatrix replaces the placeholders with her own rules for minutes.